**Q: My answer in the Ruby MCP tutorial client ended with `[Stopped after 10 tool-use turns]`. Did the server crash?**

No, that message comes from the client's own turn limit. In the Ruby client from the Model Context Protocol (MCP) "Build an MCP client" tutorial, it means that Claude kept asking for tools, so the client stopped at `MAX_TOOL_TURNS` and returned the text it had collected so far. This code appends the note:

```ruby
if response.content.any?(Anthropic::Models::ToolUseBlock)
  final_text << "[Stopped after #{MAX_TOOL_TURNS} tool-use turns]"
end
```

The note appears when the last response still contained tool requests, and those final requests were not run. The cap exists so that one query cannot loop indefinitely.